Proof that Claude's call reached Salesforce under the right account shows up in the integration user's login history, found in Salesforce Setup. To produce a call worth checking, post a request like this one in a fresh thread, in a channel that has the connector switched on:

```text
@Claude list the five most recently modified Opportunities in Salesforce.
```

Together, these two steps are how an admin tests the Salesforce connection for Claude Tag.